Redacting a memory version, the record of one change to a memory, takes a POST request in Anthropic's beta API for memory stores. The caller starts from the path of that version, which holds `memory_store_id` and `memory_version_id`, and appends `/redact` to it.

```
POST /v1/memory_stores/{memory_store_id}/memory_versions/{memory_version_id}/redact
```

The API reference lists this endpoint as Redact a Memory Version.